**`block_binding: Extra inputs are not permitted`. Cause?**

There are two possibilities on the Claude API. The `block_binding` object, which sits inside `thinking` and holds `prefix_mismatch_behavior`, depends on a beta header, so the first possibility is that `anthropic-beta: thinking-binding-controls-2026-08-01` didn't reach the API; a proxy or library might have stripped it. The second is that thinking is off in the request, meaning `"disabled"` or `"between_tools"`.

On a model with preserved thinking, such as `claude-sonnet-5-6`, `"drop_block"` needs the `"adaptive"` type:

```json
{
  "thinking": {
    "type": "adaptive",
    "block_binding": {
      "prefix_mismatch_behavior": "drop_block"
    }
  }
}
```

Switching to `"adaptive"` turns thinking on and adds output tokens, so with thinking off, remove the invalid blocks by hand.